A batch of exported access records at a genealogy website gets spot-checked twice in a month. Both checks end with a record left unproven after a short wait, yet the exit codes differ, and the developer assumes a bug.

The difference is intended. `axt-verify events FILE` proves that events held in a file are committed in the Access Transparency transparency log (beta), and it judges each event's index against the checkpoints, the log's signed summaries.

If no published checkpoint covers the index within the wait of up to a minute, the exit status is `3`, and the check is run again later. The same event still uncovered on two runs at least a day apart counts as a verification failure.

If the latest checkpoint already covered the index when the check started, but no inclusion proof is served before the wait ends, the exit status is `1`, a security finding.